A user who has to leave setup partway keeps their earlier answers. Saying "stop", "pause" or "let me come back to this" leads to a partial configuration being saved at `~/.claude/plugins/config/claude-for-legal/privacy-legal/CLAUDE.md`. Fields still unanswered are marked `[PENDING]`, a different marker from `[PLACEHOLDER]`, and the file opens with a comment recording the stopping point:

```
<!-- SETUP PAUSED AT: [section name] — run /privacy-legal:cold-start-interview to resume -->
```

On the next run the user is asked whether to pick up there or start over, with answered questions left alone. Claude is directed to do this by the privacy-legal cold-start-interview skill in anthropics/claude-for-legal.